The executive-briefing skill in Anthropic's claude-agent-sdk-demos repository has style guidelines with a "Do" list of five items. Claude is told to use numbers and metrics where possible, to keep sentences short and direct, and to use bullet points liberally. It is also told to highlight decisions that need to be made and to include clear next steps with owners. These rules apply to the briefings the skill produces from research findings.